Mei leads a mobile team and wants to run Claude's setup in her own Slack channel without control over the whole workspace.

The channel manager role in Claude Tag fits, because it covers only assigned channels. There she can create an access bundle if the channel has none, and edit credentials or plugins in a bundle created for the channel, though not in a bundle an Owner or Claude Tag admin created or one that other channels share. She can set the default model, channel instructions, **How Claude participates**, and repositories her GitHub account administers.

She can't pair a workspace, edit a bundle's repositories, domains, or instructions, or add or change channel rules. Setting guest channels to **Full access** or back to **Inherit**, changing other scope page settings such as the **Enable Claude Tag** switch, and adding another channel manager are also closed to her.